**Briefing: the tres-ledger-link skill**

*What it is.* tres-ledger-link is a skill in the TRES Finance plugin for Claude Code. It produces a TRES Finance dashboard URL that opens the ledger's Transactions tab with a set of filters applied.

*When it applies.* The skill serves general, ad-hoc filtered views that a user describes in plain English. Any request for a ledger, dashboard or filter link is supposed to go through it, and its rules forbid Claude from hand-crafting a ledger URL outside the skill.

*Simple parameters.* Some requests need just one value. `savedFilters` carries a single saved-filter ID, in the form `?savedFilters=<id>`. The `description` parameter and the `globalSearch` parameter each carry one string.

*Quality control.* Step 4 of the skill is a checklist of 10 rules. Claude is instructed to walk every generated URL through it and to fix any failing rule before the link is handed over. Three of the checks are these:

- The path is exactly `/ledger`, with no tab suffix and no `?id=...`.
- Spaces are URL-encoded, so `Custom date` is written `Custom%20date`.
- The URL contains only filters that the user asked for.

*Delivery.* The finished URL is sent on its own line for easy copying. Alongside it, Claude briefly lists the filters encoded in the link and names the org subdomain it used, which is the `<org-subdomain>` in `https://<org-subdomain>.tres.finance/ledger`. That summary lets the user check the link before passing it on to a customer.